**My agent has lots of MCP tools, a few subagents and several memory files, and the context fills up early. How do I find which individual ones take the most room? I'm using the TypeScript Agent SDK.**

Call `getContextUsage()` and read three arrays in the response. `mcpTools` attributes tokens to individual MCP tools, with `name`, `serverName`, `tokens` and an optional `isLoaded` on each entry. `agents` does the same for subagents, with `agentType`, `source` and `tokens`. `memoryFiles` lists every loaded memory file with its `path`, `type` and token cost.

```typescript
// q is the Query object that query() returned
const usage = await q.getContextUsage();
for (const tool of usage.mcpTools) console.log(tool.serverName, tool.name, tool.tokens);
for (const agent of usage.agents) console.log(agent.agentType, agent.tokens);
for (const file of usage.memoryFiles) console.log(file.path, file.tokens);
```